Couriers say a delivery-dispatch agent built on Claude has felt sluggish and wordy since a new tool was added, although its route suggestions still grade well. The developer has been timing a few requests with a phone stopwatch and counting tool calls in the logs by eye.

The eval runner, the script that runs the app against each test input, can do that bookkeeping. Besides output quality, it can log side-channel metrics on every case, among them cost, latency, tool-call count, and output length in words or tokens. When an eval is built with `/claude-api build-eval`, these are offered as a menu and the developer picks the ones that matter for the flow. Choosing latency, tool-call count and output length puts them in the report's full viewer as columns, where a slow case with many tool calls is easy to spot.